A veterinary clinic's assistant has two late-arriving abilities. Prescription refills are fully specified in advance but should wait until a pet is selected. A lab-results lookup can't be described until the clinic's lab vendor is identified mid-chat.

Claude Platform's Messages API treats these cases differently. The refill tool is known at the first request, so it goes in `tools` with `defer_loading: true`, which withholds it until a `role: "system"` message offers it by reference:

```json
{"type": "tool_addition", "tool": {"type": "tool_reference", "name": "refill_prescription"}}
```

The lab lookup is defined by value, meaning that its `tool_addition` block carries a full `tool_definition`. That form is reserved for tools that are unknown at the start or that change later. It is in beta under the `inline-tools-2026-09-15` header, on models that support mid-conversation system messages, such as `claude-opus-5-6`. At least one tool in `tools` should stay non-deferred.